**Thin results when asking Claude for health trends**

A request such as "Help me understand my workout patterns over the past month" depends on having past records to compare. When the answer seems incomplete, a short history may be the reason: someone new to Android's health data platform might not have accumulated enough for trends yet. The platform is Health Connect, which Claude for Android reads in beta on Pro, Max, and Ultra plans, in the US, on Android 14 or later.